Weeks after an observatory connected Claude to its telescope scheduler, the one-time installation credential is still valid and sits in the same environment file as the everyday connection credential. Cleanup never seemed urgent.

These are the setup token and the connect token of an MCP tunnel in Claude Enterprise, and the pair is dangerous. An attacker who holds both can add their own certificate authority (CA), run a proxy that Anthropic trusts, and read the observatory's requests, including OAuth tokens. The tunnel's TLS session doesn't stop this impersonation.

Revoke the setup token after setup; there is a revocation procedure for Helm and one for Docker Compose. Revoking doesn't undo earlier misuse, because a CA stays trusted after the token that added it is revoked, until an Owner revokes the CA. If both tokens could be exposed, follow the compromise response.